**I lost my copy of a secret. Can I pull it back out by fetching that one credential from the Claude Tag Bundle?**

No. Get Bundle Credential, in the beta organization API, returns one credential of a Claude Tag Bundle, but the secret is not part of the response. The endpoint takes both the Bundle's ID and the credential's ID in the path:

```
GET /v1/organizations/claude_tag/bundles/{bundle_id}/credentials/{credential_id}
```

Other routes won't help either. Listing the Bundle's credentials returns no secret, and once a secret is submitted through Create Bundle Credential, no response returns it.